A school-timetable generator has run untouched for a long time, with Claude writing and running Python through `code_execution_20250522`. The maintainer wants to move to a newer Claude model and intends to swap only the model name.

The tool version deserves a look during the same upgrade. Older versions of the Claude API code execution tool, which runs Claude's code in a sandboxed container, aren't guaranteed to stay compatible with newer models. When adopting a new model, he should check which tool versions it supports and prefer the newest one his integration can handle.

His version, `code_execution_20250522`, is Python only, and there is an upgrade path from it to the latest tool version. The current versions are `code_execution_20250825`, `code_execution_20260120` and `code_execution_20260521`. They support Bash commands and file operations, and the newest is `code_execution_20260521`.